The Changelog of the Model Context Protocol (MCP) Governance Working Group charter has an entry for 2026-12-17 that reads "Matched change routes and PR access to current policy". On that date the charter was updated in two respects: its change routes and its pull request (PR) access were matched to the policy then current. The update followed the Core Maintainers' approval of the charter on 2026-10-11.